**Could someone show me a complete tool definition?**

*I learn best from examples. I have a function that fetches a building code section by its identifier. How would I describe it to Claude through the Claude API?*

Here is a full definition for that function, ready to go in the request's `tools` array:

```json
{
  "name": "lookup_building_code",
  "description": "Look up a specific building code section by its identifier. Returns the full text of that code section.",
  "input_schema": {
    "type": "object",
    "properties": {
      "section": {
        "type": "string",
        "description": "The building code section to look up"
      }
    },
    "required": ["section"]
  }
}
```

The top-level `description` covers both what the tool does and what it returns. Inside `input_schema`, the input is an object with one string property, `section`, which has its own description and is listed under `required`. Claude requests the call, and your code runs the lookup.